`client.beta.organization.apps.projects.tags.retrieve`, the Python SDK call that reads a claude.ai project's tags through the Admin API, accepts both kinds of project. A classic project bundles chats and has an ID starting with `claude_proj_`. A project in the new projects experience is one ongoing conversation, and its `chan_` ID goes in the same position.

```python
client = anthropic.Anthropic()

project_tags = client.beta.organization.apps.projects.tags.retrieve(
    "claude_proj_01KGp4eZNug9ri4kE35RSppq"
)
```

Project tags are labels such as `cost_code`, and these endpoints are in beta for eligible Claude Enterprise organizations. Support for both kinds has exceptions: some projects, including those protected with trusted devices, return a `404` error.